The `zoom-meeting-sdk-web` skill, which belongs to the partner-built Zoom plugin for Claude in Anthropic's knowledge-work-plugins repository, covers embedding Zoom meetings in web applications with the Zoom Meeting SDK for Web. It carries a notice marked important and labeled March 2026. The notice says that apps joining meetings outside their own account will require either an App Privilege Token (OBF) or a ZAK token. The condition concerns meetings outside the app's account.